**Map your features to endpoints before promising that customers pay**

Whether a product feature's Claude cost can go to the customer depends on the API behind it. Work done with Message Batches or Claude Managed Agents can't be passed on, and neither can a Messages API request involving billable code execution. Other `/v1/messages` calls qualify, as do calls to `/v1/chat/completions`, the OpenAI SDK compatibility endpoint. Those are the current bounds of Linked billing, which is in beta within Claude Platform OAuth. Contact Anthropic support to ask for another endpoint.